**How Champion Kit commands ask questions**

A Champion Kit command in Claude Code can be typed with nothing after it, for example:

```
/champion-kit:hackathon
```

It states in one line what it will make, checks the repo for sensible defaults, and asks a few questions one at a time. Saying "go" accepts the defaults. Answers added after the command mean it asks only for what is missing. Reading git history, issues, chat or session transcripts, creating a calendar event, and writing any file still wait for the user's own yes.